**Pointing the Python Agent SDK at an MCP server URL**

To describe an MCP server that is reached at a URL, a Python Agent SDK configuration needs two keys: `url` and `type`. Unlike the stdio variant, where `type` may be omitted, here it is mandatory. Headers are optional and go in a `headers` dict of strings. Setting `type` to `"http"` gives an `McpHttpServerConfig`, and setting it to `"sse"` gives an `McpSSEServerConfig`.

```python
http_server = {
    "type": "http",
    "url": "https://example.com/mcp",
    "headers": {"X-Team": "docs"},
}

sse_server = {"type": "sse", "url": "https://example.com/sse"}
```